Fine-grained tool streaming is a Claude API feature that lets Claude stream the parameters of a tool call without buffering them and without JSON validation. Anthropic launched it in beta on June 11, 2025. At that launch, a developer turned it on by sending this beta header value:

```
fine-grained-tool-streaming-2025-05-14
```

The date inside the header value, 2025-05-14, differs from the launch date.